Mei looks after Office add-ins for an engineering firm that uses Claude for M365 on Google Cloud Vertex AI. Department heads want to see their own team's activity in the tracing backend, and she has been considering a separate manifest for each department just to vary one label.

The manifest suits a value shared by everyone. For an `otlp_resource_attributes` value that differs per user, Claude for M365 offers a bootstrap endpoint or an ID token claim. That key adds custom attributes to every span and log record sent to her OpenTelemetry collector.

With `entra_sso=1`, the add-in sends the user's Microsoft Entra token with each bootstrap request, so her endpoint can return a different value for each user or team. If the firm has its own Entra app registration, an ID token claim can also carry a per-user value. The key is ignored when users sign in with a Claude account.